**Activating or deleting an organization's external storage entry**

Deleting an external storage entry is a DELETE on `/v1/organizations/external_storage/{external_storage_id}`, and the response type is `BetaDeletedExternalStorage`. Activating one is a POST to that path with `/activate` appended, and the response type is `BetaExternalStorage`. In the Anthropic TypeScript SDK's beta organization API, the methods that perform these requests are `delete` and `activate` on `client.beta.organization.externalStorage`.

```ts
// client: SDK client; params: request parameters
client.beta.organization.externalStorage.delete(externalStorageID, { ...params });   // DELETE
client.beta.organization.externalStorage.activate(externalStorageID, { ...params }); // POST .../activate
```